**Q: After an incident we have to reconstruct what an MCP tool call did. Does any MCP community group look at what a financial firm needs for that?**

Yes, the Financial Services Interest Group (FSIG) does. Among its in-scope topics is "auditability and operational control," which means identifying what a financial institution needs to know about a Model Context Protocol (MCP) tool call. The topic covers two situations: reviewing an action that was taken, and investigating an incident, which is your case. The work is about pinning down the information an institution requires, so a description of what you needed to know about the tool call during your investigation fits the group's discussion directly.